**Bounds on replacing a human approver in openshell-policy**

Letting a model stand in for the person who approves access requests raises the question of what it may approve. The openshell-policy reference in anthropics/claude-quickstarts answers with fixed bounds. Deterministic gates run first. Approval beyond the signed ceiling on network access is impossible, and approval past OpenShell's risk findings needs an operator's permission. The asking agent's rationale arrives labelled as untrusted. A request that is too broad is narrowed through a rejection whose reason tells the agent what to request. The optional component working under these bounds is the Claude reviewer, set with `review.mode: claude`.